"My dashboard has been blank since this morning," writes a shop manager. Luis, working the morning queue at an analytics vendor, is about to send the ticket straight to Engineering. He doesn't know whether someone has already reported the same thing.

Among its best practices, the `/ticket-triage` skill in Anthropic's customer-support plugin says to always check for duplicates and known issues before routing, that is, before choosing the team or queue that handles a ticket. The skill gives four checks: search by symptom, search by customer, search by product area, and compare against documented known issues.

If Luis finds a duplicate, he links the new ticket to the existing one, tells the customer it is a known issue being tracked, and adds any new information to the existing ticket. He also bumps the priority if the new report adds urgency, such as more customers affected.